**Declaring the wait tool adds a requirement for a second model**

Simply including the wait tool in a Claude Messages API request, before any call is running, raises a requirement beyond the main model. So does having a running or late tool result in `messages`. If the request also uses an advisor, the model behind it needs to support async tools, and the API answers with a 400 error when it doesn't. The setting to verify is the `model` of the advisor tool.